Moving forward through Claude's recorded file edits takes the `n` key, and moving back takes `p`. Either `c` or `Escape` closes the view. A user who prefers the mouse can click the on-screen buttons instead. These are the controls of the review pane in Replay Theater, a Claude Code mod (a plugin that draws its own UI) from the anthropics/claude-code-playground repository.